**Error: "Please try again. You may need to reconnect with your Google Drive account"**

This Claude error is resolved by reconnecting the Google account:

1. Find the Google connector and click it to view its details.
2. Click "Disconnect."
3. Click "Disconnect" in the confirmation message.
4. Use a Google Workspace feature in a chat, and Claude redirects to Google to re-authenticate.

If the problem continues, go to myaccount.google.com/connections, search for the Claude connection, open its settings, and choose "Delete all connections."